**An older Sonnet and a new customer**

A landscaping-quote assistant has run on Claude Sonnet 4.6 through the Claude API, condensing long garden-design chats while clients keep replying. A new customer wants it served from Microsoft Foundry (hosted on Azure), or failing that Amazon Bedrock.

The mechanism in use is background compaction, a beta (header `compact-2026-09-04`) that summarizes earlier messages in parallel with the conversation. Neither requested platform lists Sonnet 4.6 for it. The same gap applies to Claude Fable 5.2, Claude Opus 5.6 and Claude Opus 4.6, so switching among these four doesn't help. All four are listed on five platforms: the Claude API, Amazon Bedrock (bedrock-runtime), Claude Platform on AWS, Claude Models on Google Cloud (Google managed) and Microsoft Foundry (hosted on Anthropic). The team can propose one of those, or pick a model that the customer's platform lists, such as Claude Sonnet 5.5.